**Decision guide: choosing a practice setting in the ai-governance-legal setup interview**

The `cold-start-interview` skill of Anthropic's `ai-governance-legal` plugin, in the `claude-for-legal` repository, asks for your practice setting one time, near the start. Every skill in the plugin consults the resulting governance team and escalation matrix before telling you to involve someone above you, so the choice determines which escalation questions follow.

**If you practice solo or in a small firm with no hierarchy,** approval-chain questions are skipped or reframed. You are asked when you call in outside counsel or a colleague for a second opinion, and escalation means "consult" instead of "route for approval."

**If you work at a midsize or large firm,** expect questions on your approval chain, billing thresholds and who signs off above you. The standard escalation chain in Part 4 of the interview applies.

**If you are in-house,** the questions cover your escalation matrix, who the GC or CLO is, and when something goes to the business. Part 4's standard escalation chain applies here too.

**If you work in legal aid or a clinic,** Part 4 takes a supervision-model framing: who supervises, and when a matter goes up to the supervising attorney.

**If you work in government,** you are asked who inside the agency or office owns approval above the attorney's authority.

**If none of these fit,** say so. For practices such as international arbitration, tribal court, military justice or maritime work, the skill tells Claude to invite a description in your own words and build the practice profile (the plugin's configuration file) from it, flagging which template fields were filled, adapted or left empty. The skill's reasoning is that a profile built from a forced fit is worse than a sparse profile built from what is actually true.